The Microsoft 365 connector for Claude links Claude to four Microsoft services: Outlook, SharePoint, OneDrive, and Teams. People in an organization that has set it up can ask Claude questions about their content in those services. The connector also includes write tools, which are the tools that let Claude change content. When write tools are on, Claude can send mail or update files on a person's behalf in addition to answering questions.